While cleaning up an inherited configuration for her university's third-party (3P) deployment of Claude Desktop, an IT specialist flipped `chatAdvancedFileAnalysisEnabled` on and off. Nothing changed on any current computer, and she wondered whether the policy was reaching the devices at all.

The setting no longer exists. Claude Desktop v19.56994.1 (2026-12-22) removed `chatAdvancedFileAnalysisEnabled`, and the removal was marked as a breaking change. The setting had stopped working a few days before that: versions from 4.16336.0 on have ignored it since December 17, 2026.

Its replacement is `desktopHome`. She can drop the old key from her configuration for those versions and turn to `desktopHome` instead. The lack of any effect says nothing about whether her policy reaches the devices, because those versions ignore the old key either way.